**Why a join failure gets classified: the data-consolidate skill in Claude for Manufacturing**

Claude for Manufacturing, an Anthropic plugin published as a reference implementation that is not actively maintained, includes a skill called data-consolidate. When two datasets are joined on a key, such as a part number or a work order number, some rows find no partner. The skill treats such a mismatch as usually a real business problem in disguise, not as a nuisance to be counted. Every unmatched row is placed in one of eight mismatch classes, and each class is reported separately with counts and example rows.

The skill's reference on mismatch classes states the principle directly: "A count on its own is not a finding." A plant person who is told "312 mismatches" has nothing to act on. The same person, told that "298 of them are one export covering three days the other does not", knows to re-run tomorrow.

That example also explains the order of work. Class 7, the date-window mismatch, is checked before any other class is reported. When two exports cover different dates, apparent mismatches appear across every key at once, and such gaps explain most large mismatch counts. The skill looks at window overlap first, then key shape, then genuine one-sided records.

Separate reporting matters especially for two classes that look alike in a join. Class 1, the orphan record, references a key that does not exist on the other side at all, and it is a problem. Class 6, the genuine one-sided record, such as an ERP part that has never been produced, generally is not. The skill keeps them clearly apart, because merging them makes the whole report look like noise.